While filling in settings for a chatbot demo, a freelance web developer notices that the Amazon credential names have an extra letter at the front. She suspects a typo and is about to delete it.

The extra letter is intentional. The Claude Customer Support Agent, a quickstart in Anthropic's anthropics/claude-quickstarts repository, is configured through a `.env.local` file in the root directory holding three variables:

```
ANTHROPIC_API_KEY=your_anthropic_api_key
BAWS_ACCESS_KEY_ID=your_aws_access_key
BAWS_SECRET_ACCESS_KEY=your_aws_secret_key
```

The first holds the Claude API key, and the other two hold the AWS access key and secret key. The README notes that it adds a "B" in front of the AWS variable names on purpose, giving `BAWS_` in place of `AWS_`, for a reason it connects to deploying the app. She should keep the names exactly as written and replace only the placeholder values with her own keys.